**Can I reuse an existing bucket for Managed Agents files on Kubernetes?**

*We have an S3 bucket for logs that archives old objects automatically. Fine to use it as storage for the Files API on self-hosted Claude Managed Agents?*

That bucket fails on two counts, so create a new one. On Kubernetes, the bucket serving as the file store for the Files API (in preview on self-hosted servers) has these requirements:

* It's private.
* It holds nothing else, which rules out sharing it with logs.
* It has no rules that delete, archive, or lock objects, which rules out your archiving rule.

Because you're on AWS, one more condition applies: create the bucket in the same account as your server's identity.